A retry in the middle of a resumed turn is not free. Once the Claude API serves that retry, it is billed like the other served requests of the turn, at the rates that model pricing lists for the model. This is the basic billing rule of the beta feature called Resumable Messages: the unit of billing is the served request, and a turn can contain several of them. On a cloud platform, the rates to consult are under cloud platform pricing.